A marketing lead wants to know what an agent does when asked for something it has no ready-made feature for, such as a short video of her team's releases.

An internal Atlassian demo, reported in Anthropic's Atlassian case study, tested this with Rovo Max, the Claude-powered, early-access mode of Rovo Chat. Someone handed it a Jira board and asked it to "create me an Instagram reel" for everything the team had shipped. The agent had no Instagram access and no built-in way to make video. It read the board, followed linked context through Teamwork Graph, Atlassian's connected map of a customer's apps, and pulled in Figma designs and Google Docs. It found video-generation libraries, wrote its own script and produced a reel with the right announcements. It stopped only where it needed an Instagram account, which a human provided.